**Why does my MCP elicitation work locally but seem tied to one process?**

*So my tool pauses, asks the user something, and carries on. Fine on my laptop. A colleague says it won't survive a load balancer. Is she right?*

She is, unless routing is sticky. SEP-2322, a Model Context Protocol proposal created 2026-02-03, described how many MCP SDKs handled elicitation (a server asking the client for more information) at that time: in-line but async. The server waited for the elicitation response and only then sent the tool call response on the original SSE stream. That approach works for MCP servers that are a single process or that can ensure sticky routing of requests. The proposal's replacement style makes no assumption that one process handles the whole exchange.